**Q: Out of the box, who can make smart reports in Claude Enterprise? Anyone with an account?**

Having an account isn't enough. Smart reports show how your organization uses Claude, and by default four kinds of users can create and view them: Primary Owners, Owners, Admins, and people in custom roles that have analytics view access. Admins and owners can always run reports. A member who holds none of those roles has no default access. To let such a person run reports, for instance a team lead, you can use delegated access, which lets them report on only the groups, departments, or cost centers chosen for them without becoming an admin.